# Help desk questions: Code sessions in Claude Desktop

**Claude can't read the file I attached. Why?**
Your administrator may have set `blockReadsOutsideWorkingDirectories`. In a local session, a file attached or `@`-mentioned from outside the working directories is then unreadable to Claude. Move it into the session's folder or an allowed folder first. Switching permission modes won't help, because the file tools refuse such reads in all of them.

**What are the working directories, and what is the block for?**
They are the session's folder together with any allowed roots listed in `allowedWorkspaceFolders`. The block exists because a session can read content that steers Claude into your files. It isn't a guard against you, the user.

**The key is set, yet one session wasn't blocked. How?**
The key requires Claude Desktop 1.46388.1 or later and works only when the session runs Claude Code v2.1.257 or later. When the app can't install its current Claude Code engine and the session runs an older-than-v2.1.257 engine still on the device, the block is absent and a warning is logged.

**One of my commands ran unsandboxed although the sandbox is running.**
Check `sandbox.excludedCommands` in your own Claude Code settings. A matching command runs outside the sandbox once it has passed the regular permission flow.

**I got a Claude Code notice about the sandbox. What now?**
On macOS or Linux, a local session shows it when the sandbox is on but didn't start. A notice ending in `Cause:` names something for your administrator to fix on the device, such as missing Linux packages. Without `Cause:`, start a new session, and if the notice reappears, send your administrator the error from the failed command above it.